For a used-car marketplace, a listing-writer agent on Claude Managed Agents should send spec checks to a separate checker agent and should never start workflow runs. The developer currently relays messages between the two in application code. The Anthropic Terraform provider can state both wishes in the `multiagent` argument of the writer's `anthropic_beta_agent` (a beta type):

```hcl
multiagent = {
  multiagent_20261001 = {
    subagents = {
      enabled = {
        predefined_agents = [
          { agent = { id = anthropic_beta_agent.checker.id, version = anthropic_beta_agent.checker.version } }
        ]
      }
    }
    workflows = { disabled = {} }
  }
}
```

`subagents.enabled.predefined_agents` lists the agents that the writer can delegate to, and `disabled = {}` switches workflows off. If the marketplace later wants workflows, the shape is the same: `workflows.enabled.predefined_agents` lists the agents that a workflow can use.